**Q: I'd like to skip the browser login and use a plain API key with the Claude API. Where does the key go?**

Put it in the `ANTHROPIC_API_KEY` environment variable. Create an API key first, then export it in your shell:

```bash
export ANTHROPIC_API_KEY="sk-ant-..."
```

Replace `sk-ant-...` with your own key. The Anthropic SDK and the `ant` command-line tool both read the variable automatically, so in Python `Anthropic()` works without a key in your code. This `export` covers only the current shell session. Setting the key for every new shell, or on Windows, is a separate configuration step.